**Project sharing in Claude: eligibility**

Project sharing lets a Claude user give other people in the same organization access to a project. It is available on Team and Enterprise plans. One exception applies on those plans: an admin can turn off project sharing, and in that case users can't share projects. Where sharing is allowed, it starts from the "Share project" button to the right of the project name.